Before approving a new tool for his firm, an IT administrator wants two answers: which server it talks to, and which tasks come packaged with it. The tool under review is the Juniper Square plugin for Claude.

The plugin contains one connector and six skills. The connector, named Junipersquare, connects to mcp.junipersquare.com. The skills are capital-call-follow-up, contact-import, data-room-builder, document-coverage-audit, entity-org-chart and investor-tearsheet. Each handles one job in Juniper Square: finding investors who still owe on a capital call, importing people into the CRM without duplicates, building an offering data room, checking that investors received their documents, charting investment entities with ownership, and preparing a one-page meeting brief. For his review, the administrator can record mcp.junipersquare.com as the address and those six names as the contents.